**Does the regulatory-legal plugin check anything before it helps certify that we comply with a rule?**

Yes. The gap-surfacer skill, the shared tracker framework in the regulatory-legal plugin of Anthropic's claude-for-legal GitHub repository, has what it calls a consequential-action gate. The gate applies before a gap is closed as resolved, and before any output that certifies compliance with a regulatory requirement. Four kinds of output are named: an internal attestation, a board report, an audit response and a regulator response. At that point the skill tells Claude to read the `## Who's using this` heading in the plugin's config file and check the user's Role:

```
~/.claude/plugins/config/claude-for-legal/regulatory-legal/CLAUDE.md
```

If the Role is Non-lawyer, the skill has Claude ask about attorney review before going further.